**I already have an RFC 6962 Merkle tree implementation. Does it work for Anthropic's Access Transparency log, or is the hashing custom?**

The hashing is plain RFC 6962. In an organization's Access Transparency transparency log (beta), a leaf hashes as `SHA-256(0x00 || entry)` and an interior node hashes as `SHA-256(0x01 || left || right)`. Watch what you pass in as the entry. It begins with its own schema-version byte, `0x01` or `0x02`, followed by the event's canonical JSON. That byte belongs to the entry and does not replace the `0x00` leaf prefix, so both bytes end up in the hash input.

```python
import hashlib

def leaf_hash(entry: bytes) -> bytes:
    # entry = version byte + canonical JSON bytes
    return hashlib.sha256(b"\x00" + entry).digest()

def node_hash(left: bytes, right: bytes) -> bytes:
    return hashlib.sha256(b"\x01" + left + right).digest()
```